**`mcp_servers` and `allowed_tools` with custom tools**

`mcp_servers` and `allowed_tools` on `ClaudeAgentOptions` connect custom tools to Claude in the Python Agent SDK. The first maps a key to a server built by `create_sdk_mcp_server()`, and the second lists tool names. Below, those names contain the key `calc`, not the server's `name`, `calculator`.

```python
from claude_agent_sdk import tool, create_sdk_mcp_server, ClaudeAgentOptions


@tool("add", "Add two numbers", {"a": float, "b": float})
async def add(args):
    return {"content": [{"type": "text", "text": f"Sum: {args['a'] + args['b']}"}]}


@tool("multiply", "Multiply two numbers", {"a": float, "b": float})
async def multiply(args):
    return {"content": [{"type": "text", "text": f"Product: {args['a'] * args['b']}"}]}


calculator = create_sdk_mcp_server(
    name="calculator",
    version="2.0.0",
    tools=[add, multiply],
)

options = ClaudeAgentOptions(
    mcp_servers={"calc": calculator},
    allowed_tools=["mcp__calc__add", "mcp__calc__multiply"],
)
```